**Structure rules for financial models in Anthropic's xlsx skill**

Anthropic's xlsx skill sets three structural defaults for financial models, which the user or an existing file can override. Every assumption sits in its own labeled cell, and formulas refer to that cell:

```
=B5*(1+$B$6)
```

The skill rules out the hardcoded form `=B5*1.05`. Formulas also stay consistent across every projection period, since the skill calls a lone edited cell mid-row "the commonest silent error". Finally, denominators that can be zero are guarded.